The Orion by Gravity plugin for Claude includes five tools whose names concern metrics. They are `list_metrics`, `get_metric`, `get_metric_results`, `get_metric_insights` and `execute_metric`. All five appear in the tool list on the plugin's Claude marketplace page, which presents Orion as an autonomous AI analyst that works with a business's metrics.